**Q: Tool counts and durations don't mean much to my users. Could I get a readable description of what a subagent is up to while it runs? And does that only work for background ones?**

Turn on the `agentProgressSummaries` option, which version 0.2.72 of the Claude Agent SDK for TypeScript added. It enables periodic AI-generated progress summaries for running subagents, and it covers both foreground and background subagents, so it is not limited to background work.

The summaries arrive on `task_progress` events, the SDK's progress-reporting events, in a `summary` field that was new in that release. Read that field as the events come in and display the text to your users.